**Top-level fields returned when retrieving a project document via the Compliance API**

*Question:* I'm writing a type definition for the response of the Claude Compliance API call that fetches a single project document. What keys sit at the top level?

*Answer:* `GET /v1/compliance/apps/projects/documents/{document_id}` returns an object with five top-level fields: `id`, `content`, `created_at`, `filename` and `user`. The first four are strings, while `user` is an object or null. A sample 200 response:

```json
{
  "id": "claude_proj_doc_01Qr8StUvWxYzAbCdEfGhJjK",
  "content": "# Design notes\n\n- Item one\n- Item two\n",
  "created_at": "2025-03-12T18:22:41.123456Z",
  "filename": "design-notes.txt",
  "user": {
    "id": "user_01WxYzAbCdEfGhJkMnPqRsTu",
    "email_address": "jane.doe@example.com"
  }
}
```

Make `user` nullable in your type, since the creator information can be absent.